**Q: Similarity search tells me a payment looks like earlier ones. How would a fraud agent notice money going around in a circle between accounts?**

That calls for graph traversal. The Claude Cookbook's MongoDB Atlas fraud-review example for Claude Managed Agents uses `$graphLookup` to follow `sender.account_number` -> `recipient.account_number` links and surface a network such as a circular money-flow ring. Its Python helper `summarize_ring` reduces the chain to signals that include `network_size`, `circular_flow` and `suspicious_patterns`:

```python
graph_doc = next(
    iter(coll.aggregate(build_graph_pipeline("ACC-RING-A", collection=coll.name))), {"chain": []}
)
ring = summarize_ring(graph_doc, seed_account="ACC-RING-A")
```

For `ACC-RING-A`, the run showed a network size of 4, with circular flow and suspicious patterns both true. This is a relationship signal, deliberately kept separate from the similarity ranking.